Two apps serve a municipal swimming pool: a desktop lane-booking tool written in C# and a members' website written in PHP. Each launches an agent that works on local schedule files, and neither agent has a reason to open web pages.

The ability to drop is `web_fetch`, the built-in tool of Claude Managed Agents that fetches content from a URL. A bare `agent_toolset_20260401` enables it, so an entry in the toolset's `configs` list has to turn it off. In the C# and PHP SDKs every such entry is built from the type for its own tool, here `BetaManagedAgentsWebFetchToolConfigParams`.

C# uses an object initializer:

```csharp
new BetaManagedAgentsWebFetchToolConfigParams { Enabled = false }
```

PHP uses the static `with` method and a named argument:

```php
BetaManagedAgentsWebFetchToolConfigParams::with(enabled: false)
```

This affects only `web_fetch`; `web_search` needs its own entry from its own per-tool type.